Stopped installs count when you work out which certificate authorities (CAs) belong on a Claude Enterprise MCP tunnel, and so do installs that sit together on one cluster or host. Each is addressed separately, by its deployment directory for Docker Compose or by its name and cluster context for Helm. Two cases help in reading the outcome: a host added later shares its first host's CA, and the CA of a forward proxy shouldn't be expected among the tunnel's certificates. What you collect from every install is its CA fingerprint.